The Update API Key endpoint of the Claude API (`POST /v1/organizations/api_keys/{api_key_id}`) takes two body parameters: `name` and `status`. Neither one is required. `name` carries the name of the API key and `status` carries its status, which makes the endpoint the tool for renaming a key or changing its status. A JSON body containing both parameters looks like this:

```json
{
  "name": "Developer Key",
  "status": "inactive"
}
```